**Q: I'm new to building evals for a Claude app. I need a colleague to look over the test inputs before we run anything. Is a sample with shortened text enough for the review page?**

No. An inputs review page, the HTML page where someone checks an eval's inputs, should display all of the inputs. Show each one complete, without truncation, together with its id and its tags. Long ones can be collapsed by default, but the full text must be there.

The page also has to tell the reviewer what to do. Print the question that they are being asked to answer, and print how to respond: in chat, referring to each case by its case id.